**Content Reuse Strategy in the initiating-coverage skill**

The Content Reuse Strategy in the Task 5 reference of Anthropic's initiating-coverage skill (anthropics/financial-services repository) splits the final report three ways. Task 1 research makes up 40-50%, converted to Word with charts added. Task 2/3 model and valuation data makes up 30-40%, as extracted tables plus written interpretation. Original writing (investment thesis, projection assumptions, scenario analysis) makes up 10-20%. The file's reasons are to avoid rewriting 6-8K words that are already good, maintain quality, focus effort on quantitative interpretation and the investment thesis, and use the actual files programmatically.